Claude Academy's course on teaching AI Fluency advises that the choice among its four approaches (linear, non-linear, focused and two-loops) should match three things: the students' readiness, the available time and the learning goals. On readiness, the linear approach works best for beginners learning the AI Fluency Framework, while the other three approaches benefit more experienced students.